**`~/.claude/teams/{team-name}/inboxes/`**

This directory holds the mailbox files of teammates in a Claude Code agent team. A message to a teammate is written to that teammate's file there. When Claude Code can't create or update the file, the write fails and the recipient gets nothing. Example causes are a full disk, a directory that isn't writable, and another agent holding the inbox lock for too long.